Kwame, a market researcher, learns that his company will retire the older way of running Claude tasks on staff laptops. He has a dozen past tasks whose reasoning he wants to reread later, and he has started taking screenshots.

A command does the job. In an Enterprise organization moving to Chat and Cowork unified, members should save earlier Cowork tasks that ran on their computers before an admin turns Cowork off. Kwame opens each task he wants to keep and types:

```
/export
```

This saves the task's transcript as a zip file. The file is for reference only and can't be reopened as a task. If Kwame still needs to continue working in those tasks, Cowork has to stay on for his role and the organization, because with it off they open read-only.